Owen manages support for a maker of garden equipment. He wants an assistant whose replies about warranty terms reflect the company's own manuals, and general advice about warranties is of no use to his customers.

Retrieval-augmented generation (RAG) suits this need, because it lets Claude answer from a developer's specific documents rather than just its general training knowledge. The Claude Academy course on Claude with Google Cloud's Vertex AI describes how. Owen's developer splits the manuals into chunks, converts each chunk into an embedding (a list of numbers representing the text) and stores the embeddings in a vector database ahead of time. When a customer asks something, the question is embedded with the same model, the database finds the most similar chunk, and the question and chunk are combined into a prompt. Claude receives the relevant manual text as context for its reply.